Manual cleanup is sometimes required after screenshots are removed from a Claude computer use history on a model with preserved thinking. The application finds the earliest screenshot it pruned and deletes all `thinking` and `redacted_thinking` blocks that come after that point. This applies when `thinking.type` is `"between_tools"` or `"disabled"` on a model that accepts the chosen type. Neither type is compatible with the API's automatic alternative, the beta option of setting `thinking.block_binding.prefix_mismatch_behavior` to `"drop_block"`.